**Joining Claude Code metrics to a staff directory**

*I'd like to match Claude Code Analytics API rows to our team roster. What identifier do ordinary developers get?*

Look at the `actor` field, which names who performed the Claude Code actions. A developer who authenticated through OAuth, the most common case, appears as a `user_actor` identified by `email_address`:

```json
"actor": {
  "type": "user_actor",
  "email_address": "developer@example.com"
}
```

Join your roster on that email. Two cautions apply. Usage authenticated with an API key shows up as an `api_actor` with `api_key_name` instead, so those rows need a separate mapping. One actor can also have several records for the same day, so add them up to get that person's daily totals.